A research preview accompanied the September 22, 2026 release of Claude Opus 5.5, the model for long-running agentic coding and knowledge work. The model could be reached through the Claude API and through Amazon, Google Cloud, and Microsoft platforms, while this preview was announced for Claude Opus 5.5 on the Claude API. The feature was fast mode.